**The `"completed"` variant of `AgentOutput`**

The `"completed"` variant of `AgentOutput`, the `Agent` tool's output type in the TypeScript Agent SDK, describes a subagent task that has finished. Its required fields are `agentId`, `content`, `prompt`, `totalToolUseCount`, `totalDurationMs`, `totalTokens` and `usage`. The `content` field is an array of text blocks, each of which may carry `citations`:

```typescript
content: Array<{ type: "text"; text: string; citations?: unknown[] | null }>;
```

Seven fields are optional: `agentType`, `resolvedModel`, `modelsUsed`, `toolsUsed`, `toolStats`, `worktreePath` and `worktreeBranch`.